**Q: I assumed a task budget on Claude Platform was a hard dollar cap. Is that how I stop one session from overspending?**

No, the dollar cap is a different feature called session budgets. A session budget is a hard spending limit in US dollars on a single session, and spending is measured at public list prices. Watch the unit in Claude Managed Agents: the budget amount is given in cents, so "500" means $5.

A task budget is expressed in tokens. It tells Claude how many tokens it has for a full agentic loop, so that Claude can plan its work and finish before the budget runs out. Use a session budget to limit money spent on a session, and a task budget to let Claude pace its own work.